`type` and `name` hold identical values inside a `configs` entry, the per-tool override of the Claude Managed Agents toolset `agent_toolset_20260401`. For the shell tool, both read `bash`. Requests may leave `type` out, since the server infers it. Responses always include it. These two request entries therefore describe the same override:

```json
{ "name": "bash", "enabled": false }
{ "name": "bash", "type": "bash", "enabled": false }
```